The admin at a shift-scheduling assistant accepted Anthropic's terms this morning, and a developer is about to turn on an in-app badge that tells clients their requests aren't retained. No client traffic has moved yet.

The badge has to wait. End customers shouldn't be told that zero data retention (ZDR) applies until four things are true:

1. Access is on.
2. The company has recorded that the end customer is eligible.
3. The company has marked the end customer.
4. The end customer's traffic has been moved.

More generally, a company completes the ZDR setup steps before offering an end customer ZDR on the covered Claude models. One exception exists: if Anthropic gave the company a later date for a specific model, the steps for that model are due by that date. The terms might still need to be accepted before it. The developer can tie the badge to all four conditions for each client.